The budget for measuring and the cost limit per task are two separate spending decisions in a measured latency search for a Claude API workload. The budget for measuring is given in dollars and time, and covers either the whole plan or a smaller one with a statement of what it leaves out. The cost limit per task is needed because the plan puts paid levers on the table. A budget for measuring does not count as a cost limit per task.